One comparison against a blocklist won't cover every upload, because Anthropic doesn't always return Microsoft Purview sensitivity labels to compare. An AI security server for Claude Enterprise Inference hooks (beta file checks) therefore splits its logic four ways. When labels were read, it matches GUIDs (`found`). For file kinds that get no label read, it relies on other fields of the file frame (`not_applicable`). When a label couldn't be read (`unreadable`) or the read was skipped or unfinished (`not_checked`), the organization's policy must state the verdict. Unknown values follow the `not_checked` path. The field that selects the branch is `file.sensitivity_labels.type`.